**SELinux and `bubblewrap` in Claude Desktop Code sessions**

SELinux can prevent `bubblewrap` from starting on a Linux device or SSH host, even one where user namespaces are allowed. The logins affected are those mapped to a confined SELinux user, with `user_u` and `staff_u` as examples. The Claude Desktop Code session sandbox needs both `bubblewrap` and `socat` on Linux, but where SELinux is what blocks `bubblewrap`, don't install `socat`.